When you hand Claude a multi-step task in the unified experience, where chat and Cowork are one conversation, what it remembers from your chats is put to use in that work. What it remembered during Cowork tasks that ran solely on your own computer is treated differently and stays attached to those tasks. Both behaviors belong to the **Memory** feature of the Claude apps.